**Q: Writing the error-handling branch for our Claude streaming endpoint. The stream closed on a refusal and the fallback middleware didn't pick it up. What should that branch do?**

Choose between two paths:

1. **Retry without streaming.** Send the same request again as a non-streaming call.
2. **Handle the refusal yourself.** Let your application code decide what happens next, such as what the user sees.

This branch is worth having even with a full fallback list. Client-side fallback, the beta SDK middleware that retries a refused request on models you list, can continue a stream only when it has a credit token, and some refusals have none. Which refusals fall into that group depends on the SDK you use.